Tomasz writes firmware and prefers the text interface of Claude Code. Out of habit he clicks the Claude icon in the VS Code editor, gets the graphical chat panel, closes it, opens a terminal and types `claude` by hand. He repeats this several times a day.

The Claude Code VS Code extension has a terminal mode for this preference. With it on, the Claude icon in the editor opens the Claude Code CLI instead of the chat panel. Tomasz searches VS Code's settings for `claudeCode.useTerminal`, finds the **Use Terminal** setting, and checks the box. The link `vscode://settings/claudeCode.useTerminal` leads to the same setting.

Terminal mode requires the standalone Claude Code CLI to be installed. The copy of Claude Code that ships inside the extension is for the chat panel only and doesn't meet that requirement.